**I'm new to this. Can I see in traces why Claude declined a request, and who do I talk to if rewording it doesn't help?**

Yes, traces carry that information. With API tracing on the Claude API, the span for a request includes the refusal category, which labels the kind of refusal, and the model that served the request. That second value is useful when fallback may have moved the request to another model.

If you've reworded the request and it is still declined, contact Anthropic support and include the request ID in your message. Instructions for reaching support are at https://support.claude.com/en/articles/9015913-how-to-get-support.